**Working with a single tunnel certificate in TypeScript**

When the target is one tunnel certificate, the Anthropic TypeScript SDK expects the certificate ID, not the tunnel ID, as the leading argument. This holds for archiving it (POST /v1/tunnels/{tunnel_id}/certificates/{certificate_id}/archive) and for fetching it (GET /v1/tunnels/{tunnel_id}/certificates/{certificate_id}). Both requests give back a `BetaTunnelCertificate`. The beta methods are `archive` and `retrieve` on `client.beta.tunnels.certificates`.

```ts
// the certificate ID goes first
client.beta.tunnels.certificates.archive(certificateID, { ...params })
client.beta.tunnels.certificates.retrieve(certificateID, { ...params })
```